A seller may say that a deal for Anthropic shares has been structured so that the company's restrictions are avoided. Anthropic treats that claim as grounds for special caution about a potential scam. The same caution applies when a buyer asks for proof that the transfer was authorized and the seller has nothing to show. The proof in question is documentation of approval by Anthropic's Board of Directors, without which a transfer of Anthropic stock is void.